**Any gotchas before I put the `--env` form of `ant auth print-credentials` into our dev tooling?**

Plan for two. The first is precedence: when `ANTHROPIC_API_KEY` and `ANTHROPIC_AUTH_TOKEN` are both set, the API key wins and the token that you exported from the Anthropic CLI (`ant`) goes unused. Unset the key before the `eval`:

```sh
unset ANTHROPIC_API_KEY
set -a; eval "$(ant auth print-credentials --env)"; set +a
```

The second is lifetime. The OAuth token is short-lived, and it isn't refreshed automatically once it sits in an environment variable. A long-running script that calls the Claude API has to run `print-credentials` again before the token expires. That command refreshes the token itself if needed.